**Q: Zoom plugin for Claude, Flutter video app. The Flutter SDK skill comes before the OAuth skill, correct?**

Yes. The Flutter Video Sessions use case in the partner-built Zoom plugin for Claude (anthropics/knowledge-work-plugins on GitHub) defines a skill chain, meaning an ordered list of the plugin's skills to use for the job. It has two entries:

1. `video-sdk/flutter`
2. `zoom-oauth`

The `video-sdk/flutter` skill comes first and the `zoom-oauth` skill follows it. This chain belongs to the flow for building custom real-time video sessions in a Flutter mobile app, where the developer controls the interface instead of using the Zoom Meeting UI.